**After running the tools, I append only my results to `messages` and call Claude again. Am I missing a step?**

Yes, Claude's own turn has to go in first. Every pass of a hand-written Python loop against the Claude API adds two messages before the next `client.messages.create()` call:

```python
messages.append({"role": "assistant", "content": response.content})
messages.append({"role": "user", "content": tool_results})

response = client.messages.create(
    model="claude-opus-5-6",
    max_tokens=1024,
    tools=tools,
    messages=messages,
)
```

The `assistant` message is the full `response.content`, including the `tool_use` blocks in which Claude requested tools. The `user` message follows it and carries `tool_results`, a list with one `tool_result` block for every `tool_use` block in that response. If the response requested two tools, both results go in that single `user` message.